**Finishing an MCP server sign-in on an SSH host in Claude Desktop**

After you approve an MCP server's sign-in in your computer's browser, the redirected page may fail to load. Ignore that error and copy the full `http://localhost:` address. On a Linux remote machine where the server's `claude_desktop_config.json` entry runs `mcp-remote` with no `env` block, hand the address over from a second remote terminal. The command below waits without a prompt until you paste the address and press **Enter**:

```bash
read -r url && printf 'url = "%s"\n' "$url" | curl --noproxy localhost -K -
```

Once `Authorization successful!` shows, stop the first terminal's `mcp-remote` command with `Ctrl+C`. Back in Claude Desktop, enter `/mcp` and choose **Reconnect** in that server's row.